Claude Code can run `git` on the user's behalf, with approval. Staging changes and writing a commit message is one example, and the message follows the commit conventions that the repository already uses. A prompt of this form requests both steps at once:

```
Stage my changes and write a commit message that follows our existing style.
```